After building a new agent scenario for Anthropic's agent-sdk-workshop repository, with its config, mock data and own README written, the author lists it alongside the other breakouts (the repository's name for these scenarios). Listing is a manual edit: a row for the new breakout is added to the "Pick a breakout" table. That table is the breakout index, and it lives in `02-breakouts/README.md`.